**For the Claude API file metadata call, do I put the filename in the URL, like `/v1/files/document.pdf`?**

No. The Get File Metadata endpoint in the Claude API's beta files reference (`GET /v1/files/{file_id}`) identifies a file by its ID. Its single path parameter is `file_id`, a string holding the ID of the File. An ID looks like `file_011CNha8iCJcU1wXNR6q4V8w`, so the request path would be:

```
GET /v1/files/file_011CNha8iCJcU1wXNR6q4V8w
```

The name of the file, such as `document.pdf`, is something you get back in the `filename` field of the response. When you build the URL, `file_id` is the one value you need to substitute into that path.